An outside consultant rates the eval for a ferry-timetable chatbot on the Claude API "4 out of 10" and docks points for its small number of test cases. He does not know that the author had three days before the summer schedule launched and kept the set small on purpose.

Anthropic's eval health checklist says that an audit report serves a different purpose. It surfaces things worth a second look and does not grade the author's work. The person who built an eval, the scored test set used to compare prompts or models, almost always has context that the auditor lacks: a constraint, a deadline or a deliberate trade-off. The consultant drops the rating. He notes the case count, explains why it might matter for the comparison being run, suggests more repetitions per case, and lets the author decide.